`managed-agents-2026-04-01` is the beta header to send when working with the separate thread that each agent gets in a Claude Managed Agents multiagent session. The feature is always on in Managed Agents, and its status is beta whichever model you use. It can be used on Claude Models on Google Cloud (Anthropic managed), Claude Platform on AWS, Amazon Bedrock, and the Claude API. Its name is session threads.